`$entry->result->type` reports the outcome of one request in a Message Batch read through the Claude API PHP SDK. Here `$entry` is an item produced by iterating `resultsStream()`, the batch results method. The property holds one of four strings: `'succeeded'`, `'errored'`, `'canceled'` or `'expired'`. The spelling of `'canceled'` has a single l.

```php
foreach ($client->messages->batches->resultsStream($batch->id) as $entry) {
    echo $entry->result->type, "\n"; // 'succeeded', 'errored', 'canceled' or 'expired'
}
```